Picking up an earlier Claude Code session on Amazon Bedrock or another cloud provider is not possible if that session had Code Mode on and has already run with a Claude subscription or a Console account. Resuming it with the feature switched off is also ruled out, because these sessions resume only while Code Mode is on. Code Mode is the experimental setting under which Claude writes JavaScript that makes several tool calls in one step.